**Q: If we review each service's code carefully, one after another, why would serious bugs still slip past us?**

Some vulnerabilities come from how systems connect and work together, so a review confined to one service at a time can leave them hidden. Anthropic made this point in its November 30, 2026 announcement of Claude Mythos 5.2 in AWS GovCloud (US). It also described the exploit chain, in which several weaknesses that look minor on their own are linked together. Such a chain can allow attackers to access sensitive information, gain control of systems or disrupt key services.